Daniel assists a company's managing director, and much of his week goes to scanning a crowded diary for free time and then writing the invitation. At the Agent SDK workshop (anthropics/agent-sdk-workshop), he wants an agent that practices those same chores.

The `schedule` tool category fits. A tool category is a pre-built group of tools that a breakout's Python `config.py` turns on, and this one is useful for chief-of-staff and executive-assistant agents. It provides three tools: `get_calendar`, `find_meeting_slot` and `draft_email`. Daniel enables it with one line:

```python
TOOL_CATEGORIES = ["schedule"]
```

The category reads from the file `calendar.json`, so the meetings that his agent works with are the ones in that file. In full, the slot-finding tool is named `mcp__schedule__find_meeting_slot`.